`betas` is the named argument that carries beta headers on the Anthropic PHP SDK's beta messages call, and server-side refusal fallback for Claude Fable 5.2 depends on it. The value `server-side-fallback-2026-07-01` goes there, while `fallbacks` names the model that handles a refused request:

```php
$message = $client->beta->messages->create(
    model: 'claude-fable-5-2',
    maxTokens: 16000,
    messages: [['role' => 'user', 'content' => 'Outline this chapter.']],
    fallbacks: [['model' => 'claude-opus-4-8']],
    betas: ['server-side-fallback-2026-07-01'],
);
```

`MantleClient` and `Foundry\Client` have no `->beta` through at least SDK 1.22.0, so this call isn't available on them.